**Quick history check for a cost review: when did Claude Opus 4.7 come out, and did Anthropic charge more for it than for Opus 4.6?**

Claude Opus 4.7 launched on April 16, 2026, and the price did not go up. It was listed at $5 / $25 USD per MTok (million tokens), the same rates as Claude Opus 4.6. At that launch, Anthropic described Opus 4.7 as its most capable model for complex reasoning and agentic coding. One note for your review is that Opus 4.7 also arrived with an updated tokenizer and API breaking changes compared with Opus 4.6, and Anthropic pointed developers to its migration guides before upgrading.